A platform engineer named Tomás hears the same complaint from five teams: when Claude Code works without routine prompts, it gets blocked writing to the shared build bucket. He has been pasting the same explanation into every repository and wants to say it once.

The `autoMode` settings block is built for this. In Claude Code's auto mode, a classifier reviews tool calls and blocks what it judges irreversible, destructive, or aimed outside the environment. The `autoMode` block tells that classifier which repos, buckets, and domains the organization trusts, so it stops blocking routine internal operations. It is the place for rules that apply across projects, such as trusted infrastructure or organization-wide deny rules. Tomás lists the bucket in `autoMode.environment` and puts the block in managed settings, which distribute it to all developers. Project settings files won't work, because the classifier doesn't read `autoMode` from them.